Code that depends on an undocumented internal of `@anthropic-ai/sdk`, the Anthropic TypeScript SDK, may break on a minor upgrade. Internals that happen to be public but are not meant for external use can change incompatibly without a new major version. The same latitude covers type-only changes that keep runtime behavior working, and changes expected to go unnoticed by the vast majority of users. These three cases are the exceptions to the versioning convention that the package otherwise generally follows, SemVer.